Tool use is supported for Claude on Amazon Bedrock's `bedrock-runtime` endpoint, the one reached through `InvokeModel` and `Converse`. That support includes four named tools: the Bash tool, the Computer use tool, the Memory tool and the Text editor tool. It stops short of the server-side tools, so code execution, web search, web fetch and advisor cannot be used on this endpoint.